Gating, in a Claude API agent, means holding an action behind a check such as user confirmation. It suits hard-to-reverse actions, including external API calls, sending messages and deleting data, which makes those actions natural candidates for dedicated tools. The form of the call matters:

```
send_email                        # dedicated tool: easy to gate
bash -c "curl -X POST ..."        # shell command: not easy to gate
```